Single sign-on (SSO) in Claude Enterprise works with two protocols: SAML 2.0 and OIDC (OpenID Connect). Setting it up follows three steps in order. The administrator first verifies the organization's domain, because SSO can't be configured until that is done. Next comes a test with a small pilot group ahead of the broad rollout. Once the configuration has been validated, the administrator enforces SSO so that it is required for all access.